A wedding planning assistant checks venues, caterers and florists through separate tools. It runs Claude Sonnet 5.5 with thinking turned off through `"thinking": {"type": "between_tools"}`. Seeing `thinking` blocks in the responses anyway, the developer assumed a bug and wrote a filter that deletes them before the conversation goes back to the Claude API.

The blocks are expected, and the filter should go. Under `"between_tools"`, Claude Sonnet 5.5 does no thinking before it responds, but it does write notes between tool calls. These notes are progress updates, and they are delivered as `thinking` blocks that hold summary text.

The correct handling is to return each block unchanged, together with the rest of the turn. The assistant should neither remove the blocks nor edit their contents when it sends the turn back.